**Not linked** is one of the values under **Linked account** in the Claude Console's **Create key** dialog, where you decide who a Developer API key acts as. Selecting it yields a legacy workspace key. Don't use this key type for new integrations with the Claude API. The remaining values are your own name, marked **(you)**, which gives a personal key, and a service account, which gives a service account key and is available only to organization admins.